When an IT team needs to get Claude Cowork onto employees' computers, it chooses between central distribution with its MDM (mobile device management) tool and letting each person self-install. For Windows machines the file format matters: MSIX is the installer to pick, and the .exe is the one to avoid. What gets installed by either route is the Claude Desktop app.